A site foreman scanned a floor plan and the first page came out lying on its side. He wants it upright before sending it to the electricians. In Anthropic's `pdf` skill, from the anthropics/skills repository, page rotation is done with the Python library pypdf.

```python
from pypdf import PdfReader, PdfWriter

reader = PdfReader("input.pdf")
writer = PdfWriter()

page = reader.pages[0]
page.rotate(90)  # Rotate 90 degrees clockwise
writer.add_page(page)

with open("rotated.pdf", "wb") as output:
    writer.write(output)
```

`reader.pages[0]` selects the first page, and `page.rotate(90)` turns it 90 degrees clockwise. The turned page still has to be saved, so it is added to a `PdfWriter` with `add_page` and written out to a new file, `rotated.pdf`. This example adds only that one page to the writer, so the new file holds the floor plan alone.